Having learned that a retry should mirror the refused request, the developer of a fitness-coaching app copies the body exactly, changes the Claude model and attaches the refusal's token. The response is a 400 error that lists field names where `{fields}` appears:

```text
fallback_credit_token: {fields} must be omitted from the retry to redeem the token
```

The error belongs to fallback credit, a beta feature (`fallback-credit-2026-07-01`) that credits a retry on a fallback model for cached input. It means that the fallback model doesn't accept settings that the refused request used.

The token is still usable. The developer removes the fields named in the message and resends the request with the same token. Everything else stays as it was, because other differences can fail the match, and the resend has to happen before the token expires after 5 minutes.